Actions, branches, controllers, endpoints and extensions in CloudBees Unify, the DevSecOps platform, each have a tool named for listing them: `actions_list`, `branches_list`, `controllers_list`, `endpoint_list` and `extensions_list`. Controllers have a second tool, `controllers_data_get`, and endpoints have one as well, `endpoint_add`. The connector that lists these tools for AI agents on the Claude marketplace is the CloudBees Unify MCP Server.